**Dice in Claude: how broad is the job coverage?**

According to its Claude Marketplace listing, Dice covers every tech discipline from AI/ML to cybersecurity, and it does so across companies of all sizes. The listing also credits Dice with "30+ years of tech-only specialization," so the breadth it claims lies within technology work. These statements about history and coverage are the listing's own description of Dice. What the integration opens up inside Claude is Dice's database of active tech jobs, which you search conversationally in natural language.